# Questions About the Compliance API's Generated-File Download

**What does "Download a Claude-generated file" return?**

This endpoint of the Claude API's Compliance API returns the binary content of a file. The files it covers are the ones that the assistant made via tool use during a Claude chat.

**Which method and URL does it use?**

It is a GET request. The host is `https://api.anthropic.com`, and the path is `/v1/compliance/apps/chats/generated-files/{claude_gen_file_id}/content`, where `{claude_gen_file_id}` stands for the id of the generated file. The trailing `/content` segment is part of the path and has to be included.

**Which headers are listed for the endpoint?**

There are two. `anthropic-version` takes a string. `x-api-key` also takes a string, but it is marked optional.

**What does a complete request look like?**

With the file id stored in `CLAUDE_GEN_FILE_ID` and the Compliance API key stored in `ANTHROPIC_COMPLIANCE_API_KEY`, curl can make the call:

```bash
curl https://api.anthropic.com/v1/compliance/apps/chats/generated-files/$CLAUDE_GEN_FILE_ID/content \
    -H 'anthropic-version: 2026-10-21' \
    -H "Authorization: Bearer $ANTHROPIC_COMPLIANCE_API_KEY"
```

**Why does that command have no `x-api-key` header?**

The header is optional, and this command supplies its credential another way, as a bearer token in the `Authorization` header. Of the endpoint's two listed headers, only `anthropic-version` appears in the command, set to `2026-10-21`.

**Does the request need a method flag in curl?**

It does not. The command above sends no data, so curl issues a GET, which is the method that the generated-file download endpoint uses.